A restaurant-menu translation service has a tuning script with a fixed list of "how hard to work" values, copied from another project that used a different Claude model. The developer intends to loop through all of them, plus a baseline run with the value left out.

Both parts need correcting. On the Claude API, the effort levels a request can use depend on the model and on the `thinking` setting that the code sends. The developer looks up the accepted levels for this model and this `thinking` setting in the current effort documentation, then sweeps only those, above the default as well as below.

The baseline should name its level too. Default effort differs between Claude models, so a request that omits it can end up at a different level when the model changes. Setting effort explicitly avoids that.